**`client.beta.files.download` and `client.beta.files.retrieveMetadata`**

`download` and `retrieveMetadata` are two GET methods on the beta Files resource of the Anthropic TypeScript SDK, and they return different things. `download` fetches the file's content from /v1/files/{file_id}/content and returns a `Response`. `retrieveMetadata` requests /v1/files/{file_id} and returns `BetaFileMetadata`. Each takes the `fileID` first and an object of request parameters second. The snippet calls the SDK client `client` and the parameters `params`.

```ts
client.beta.files.download(fileID, { ...params });         // -> Response
client.beta.files.retrieveMetadata(fileID, { ...params }); // -> BetaFileMetadata
```